Which of the warehouse system's many functions did Claude turn up when it went looking for one? Adaeze, a logistics developer, wants that list in her debug log, because an agent keeps picking odd functions for pallet transfers.

In a beta Messages response from the Claude API (`POST /v1/messages`), the block to read has type `tool_search_tool_result`. It carries a `tool_use_id` string and a `content` field with two possible shapes: an error object (`tool_search_tool_result_error`) or a successful `tool_search_tool_search_result`. The successful shape lists `tool_references`, an array in which each entry has `type: "tool_reference"` and a `tool_name`.

```json
{
  "type": "tool_search_tool_result",
  "tool_use_id": "<tool use id>",
  "content": {
    "type": "tool_search_tool_search_result",
    "tool_references": [
      {"type": "tool_reference", "tool_name": "transfer_pallet"}
    ]
  }
}
```

Adaeze checks `content.type` first, since `tool_references` belongs to the success shape, and then logs every `tool_name`.